Two tickets sit in the backlog of a city parking authority's occupancy analyzer, a Go service in which Claude runs code and no Agent Skills are loaded. One asks how to carry on after a response stops with `pause_turn`. The other asks that the summary file Claude wrote in one request still be there for the next question.

Both tickets involve the same field. The Messages API reports the container that a response used, and the Anthropic Go SDK lets the program pass that id back through the `OfString` variant of `Container`. Continuing a `pause_turn` turn and keeping files across requests are two situations that call for it.

```go
if response.Container.ID != "" {
    next.Container = anthropic.MessageCreateParamsContainerUnion{
        OfString: anthropic.String(response.Container.ID),
    }
}
```

`OfString` is non-beta and applies when no skills are in use. With skills, the id goes on `OfContainers` instead.